**How to collect the meeting values for a Zoom iOS Meeting SDK app**

The Zoom plugin, a partner-built Claude plugin in Anthropic's anthropics/knowledge-work-plugins repository on GitHub, has an environment-variables reference for the iOS Meeting SDK. These steps follow that reference for the three variables whose need depends on what the app is doing: the meeting number, the passcode and the host token.

1. **Get the meeting number.** `ZOOM_MEETING_NUMBER` is the meeting identifier, and the app needs it whether it joins a meeting or starts one. Take it from the Zoom invite, from the Zoom web portal or from the Meetings API.

2. **Check whether a passcode applies.** `ZOOM_MEETING_PASSWORD` holds the meeting passcode. The reference marks it "Conditional", so it is not needed in every case. When it is needed, read it from the Zoom invite details or from the Meetings API. The web portal is listed as a place to find the meeting number but is not listed for the passcode.

3. **Obtain the host token if the app starts the meeting as host.** `ZOOM_ZAK` is the host authorization token. It is obtained through the Zoom REST API token flow, the only origin that the reference gives for it.

4. **Decide where values are kept.** The reference closes with two notes. "Keep secrets server-side only" is stated as a direct instruction. "Consider storing only short-lived meeting tokens in app memory" is phrased as a suggestion to weigh.